Kwame's first organization-wide migration left a dozen design projects behind because of missing role permissions and a few oversized file sets. He has fixed both and worries that a second run will duplicate everything that already came over.

The option he needs is "Move what's left." After fixing roles or files, he clicks it in the banner or in the Claude Design menu on the Artifacts page. It moves the remaining work from standalone Claude Design to Claude and skips anything that has already moved.

One case does produce two versions. A colleague of Kwame's grew impatient and rebuilt her landing page project by hand in Claude. Her original still moves and arrives as a separate artifact, while the rebuilt one doesn't change.